**Q: What arguments does my permission callback get in the TypeScript Agent SDK, and what should it return?**

The `CanUseTool` function in the Claude Agent SDK for TypeScript takes three arguments: `toolName` (a `string`), `input` (a `Record<string, unknown>`) and an `options` object. It returns `Promise<PermissionResult | null>`.

Three fields of `options` are non-optional:

- `signal`, an `AbortSignal` that is signaled if the operation should be aborted
- `toolUseID`, a unique identifier for this tool call within the assistant message
- `requestId`, the permission request's ID (Claude Code v2.1.199 or later)

```typescript
const canUseTool: CanUseTool = async (toolName, input, options) => {
  console.log(toolName, options.toolUseID, options.requestId);
  return { behavior: "deny", message: "Not permitted" };
};
```

Return `null` only if your app already sent the `control_response` itself. Otherwise the tool call stays blocked indefinitely.